**Modeling staff roles and groups**

A developer at a construction company is building an HR sync tool for employees who use claude.ai under Claude Enterprise. His draft data model gives each employee a list of organization roles and stores teams such as "site managers" inside the organization record.

Both choices need changing. In a Claude Enterprise organization, which is for using Claude apps such as claude.ai, each member has one Claude Enterprise organization role, such as primary owner, organization owner, or user. That field holds a single value.

Teams map to groups, which connect members to custom roles. Groups belong to the parent organization, the level that holds a company's linked organizations and that a company with Claude Enterprise normally has. His corrected model stores one organization role per member and attaches the "site managers" group to the parent.